# Change request: link Google Cloud project `customer-prod` to Anthropic

**Summary.** The project calls Claude Models on Google Cloud (Google managed) and sends user profile IDs, which identify the end customer behind each request. We propose linking it to our Anthropic organization through Anthropic's Verification Portal.

**Scope.** All accounts or projects that send user profile IDs have to be linked, and `customer-prod` is our only such project. Our own usage runs in a separate project, `internal-tools`, which stays out of scope because it needs no link.

**Target organization.** We have two Anthropic organizations. The link must go only to the one that creates our user profiles.

**Risks.** Linking can alter what the project has access to:

- Access that Anthropic granted the project earlier, for example a data retention exemption, can end.
- On this Google-managed offering, every end customer in the project can receive zero data retention (ZDR) once our company accepts ZDR terms.

**Rollback.** We have none under our control, because a platform can't unlink an account or project on its own.

**Precondition.** The project owner confirms whether `customer-prod` already has access of its own. If it does, the change is on hold until we have asked our Anthropic account team.

**Input agreed in advance.** During verification, the portal might ask what the project is used for. It serves end customers, so the answer is **Customer use**. A wrong answer might take Anthropic support to change, which is why the value is recorded here for the person completing the link.